Two environments serve a translation agency's glossary-building agent, and the staging one uses its own namespace and Helm release name. Both run self-hosted Claude Managed Agents on a GKE cluster that no longer lists Agent Sandbox `v1alpha1`, and neither was switched in time, so each sandbox chart needs a reinstall.

From the top directory of the server's release archive, these commands clear the objects Helm can't update, delete Helm's history, and install again:

```bash
kubectl -n cma delete sandboxtemplates,sandboxwarmpools --all
kubectl -n cma delete secret -l owner=helm,name=cma
helm install cma kubernetes/chart --namespace cma -f cma-values.yaml --wait
kubectl -n cma rollout restart deployment
```

For staging, the agency substitutes that environment's namespace, values files, `--set` options, and Helm release. The release name appears in the `name=cma` label selector as well as in `helm install`. One more condition applies: with Helm 4, on an install first made from the archive's Kustomize overlay, `helm install` needs `--server-side=false`.